**Is "double-check your answer" still worth adding for Claude Opus 5?**

*It's been at the bottom of every prompt I've written for ages, and I treat it as free insurance.*

For Claude Opus 5 it isn't free, and it buys nothing. The model is good at catching and repairing its own mistakes with no prompting. When you add a line like "double-check your answer" or "re-verify before responding," you are requesting a re-check that it already performs. The instruction stacks on top of the model's own behavior, so cost goes up while results stay the same. Leave such lines out of new Claude Opus 5 prompts, and strip them from prompts you carry over from earlier models.